**Covering every route to the shell in a Claude Code mod**

A guard that watches only Bash leaves a gap in Claude Code, since Claude can also run shell commands through the Monitor tool. PowerShell matters too when the mod runs on Windows or when the PowerShell tool is turned on. A mod closes these gaps in the matcher of its `tool.call` hook, the filter that selects which tool calls the hook sees. The baseline is `{ tool: ['Bash', 'Monitor'] }`, extended with `'PowerShell'` for those users. In this JavaScript line, `hook` is the function that inspects the command:

```javascript
on('tool.call', { tool: ['Bash', 'Monitor', 'PowerShell'] }, hook)
```